Halfway through multi-step migrations, a language-learning startup's budget coding agent tends to take a wrong turn. An engineer has sketched her own loop that pauses the agent and asks a second model for guidance.

That design is the advisor pattern: an executor model does the work and consults an advisor model. Anthropic measured it on DeepSWE, a set of 113 original long-horizon engineering tasks across five languages, checked by program-based verifiers. In runs on August 7, 2026, two per pairing, a low-effort Claude Sonnet 5 executor with an advisor scored 23 points above the same executor alone.

One condition matters when citing this result. Those pairings used a client-side advisor loop, like the engineer's sketch, rather than Claude Platform's advisor tool. Advisor tokens were metered per request with identical accounting, so she should count them in her own cost per task.